**Q: Zoom's edit scopes use "update", so changing a Zoom Phone alert setting must be `phone:update:alert_setting:admin`. Yes?**

No, this endpoint breaks the habit. According to the granular-scopes reference in the Zoom plugin from Anthropic's knowledge-work-plugins repository, Update an alert setting uses the action word `patch`:

```
phone:patch:alert_setting:admin
phone:patch:alert_setting:master
```

The guess is understandable, since other edit endpoints in the same reference do use `update`, including `phone:update:auto_receptionist:admin` in Zoom Phone and `webinar:update:survey` for webinars. For Zoom Phone alert settings, though, the two `patch` scopes are the only ones listed for the update endpoint.